The Claude Code Analytics API sits between two other ways of looking at an organization's Claude Code usage. Compared with the basic Analytics dashboard for Claude Code in the Claude Console (`https://platform.claude.com/spending/claude-code`), it offers more detail. Compared with the OpenTelemetry integration, it avoids the complexity. Its output is daily aggregated usage metrics that can be retrieved programmatically.